**After accepting a plan from Plan Mode (Claude Code)**

Plan Mode in Claude Code returns a detailed plan for you to review. If it looks good, accept it, and Claude works through it. Whether Claude checks in with you along the way depends on your permission mode, the setting that controls how much oversight you keep. At the end, you can see exactly what Claude did and how it reached its conclusions.